Tomás manages the product roadmap for a note-taking app on iPad. Most of what users ask for is small and fast, but some requests involve looking something up online or working through a problem in several stages. He wants to know how to divide that work between models.

Anthropic's Swift package that adds Claude to Apple's Foundation Models framework, announced in beta on June 9, 2026, supports this split. It lets an app keep quick, local tasks on the device and hand off to Claude when a request needs one of four things:

- multi-step reasoning
- code generation
- web search
- code execution

The division is possible because the package adds Claude as a server-side `LanguageModel`, called through the same `LanguageModelSession` API as Apple's on-device model. Tomás can assign the small jobs to the device and the lookups and staged problems to Claude.